A developer building a catalog-cleanup agent wants a model that notices how much room is left in the conversation and paces its work to fit. The current workaround is a counter in the app that estimates usage and warns the model.

The matching capability on Claude Platform is context awareness, and only two models have it: Claude Sonnet 4.5 and Claude Haiku 4.5. They track their remaining context window, called their "token budget," throughout a conversation and manage tasks against the space that is left.

Model choice therefore decides whether the agent gets this behavior. Claude Sonnet 4.5 is retired on Anthropic-operated platforms, which leaves Claude Haiku 4.5 as the context-aware option there, while partner-operated platforms set their own retirement schedules. Claude's memory tool pairs well with context awareness when the agent has to move from one context window to the next.